**`400 invalid_request_error` and `401 authentication_error` as Linked billing checks**

`400 invalid_request_error` and `401 authentication_error` are the expected results of two tests that confirm a Linked billing customer's OAuth access token is limited to its customer (Claude Platform OAuth, beta). The 400 comes back when a request carries the token but names another of your user profiles. The 401 comes back when a request uses the earlier access token a few minutes after a refresh has replaced it.